**Do I have to wire up a second "planner" call myself?**

*Our agent runs on a small, quick Claude model and sometimes picks a poor approach halfway through a task. I was about to write glue code that pauses, calls a bigger model for direction and pastes the reply back in. Is that the only route?*

No. The Claude API offers the advisor tool, a server-side tool in beta that covers this pattern. It pairs two models in one request. The executor is the faster, lower-cost model. The advisor is a higher-intelligence model that gives strategic guidance mid-generation, while the executor's response is being produced. You add the tool definition with type `advisor_20260301` and name the advisor model inside it. One rule applies to the pairing: the advisor must be at least as capable as the executor.